The plugin that Oleg inherited for Claude Code keeps all its files in flat folders, and a new hire could not tell the deployment pieces from the monitoring ones. He needs a layout that holds up as the plugin grows.

Multi-level organization is the approach shown in the advanced example of the plugin-structure skill, in the plugin-dev plugin of Anthropic's claude-plugins-official repository. Commands are grouped by function: CI, monitoring and admin. Agents are separated by role, orchestration versus specialized. Skills carry rich resources in the form of references, examples and scripts. In the made-up `enterprise-devops` plugin this looks like:

```
commands/
├── ci/
├── monitoring/
└── admin/
agents/
├── orchestration/
└── specialized/
skills/
└── kubernetes-ops/
    ├── SKILL.md
    ├── references/
    ├── examples/
    └── scripts/
```

The example's stated reason is scale: it lists multi-level directories for scalability under organization.